**Seeing Claude's raw streaming events in Python**

To watch each event Claude sends while it writes a reply, a Python developer keeps the usual message request and changes one thing. The request below uses an existing SDK `client` and `model`, plus a helper, `add_user_message`, that adds a user message to the list.

```python
messages = []
add_user_message(messages, "Write a 1 sentence description of a fake database")

stream = client.messages.create(
    model=model,
    max_tokens=1000,
    messages=messages,
    stream=True
)

for event in stream:
    print(event)
```

The single addition that turns streaming on is the `stream=True` argument to `client.messages.create`.